A Claude Code mod, an extension that works through hooks, gained two kinds of access in version 2.1.299, provided that managed settings installed it. To learn a session's sign-in method, and its organization and email when managed `forceLoginOrgUUID` lists that organization, the mod calls `$.session.identity()`. To get at the bytes of a document or image attached to a prompt, its `prompt.submit` hook uses `$.prompt.media`.